**The Hive Plugin for Claude: An Overview**

Hive appears among the plugins in the Claude marketplace, at claude.com/marketplace/plugins/hive. Its one-line description reads: "Manage projects, tasks, approvals, resources, and customer work in Hive."

The plugin links Claude to a person's Hive workspace. Once connected, Claude can both find and update the records kept there. The listing names projects, actions, comments, approvals, goals, resources, timesheets and CRM (customer relationship management) records. It ends that list with "and more," so those eight kinds of record are not the full set.

Three kinds of use are described for the plugin. A user can ask questions about current work, have records created or updated, and move workflows forward. The stated aim is to do these things "without switching tools."

Two statements in the listing deal with access. The first is that Hive respects the workspace permissions the user already has. The second is that authentication happens through the user's own Hive account. Both are claims made in the marketplace listing, which words them as follows: "Hive respects your existing workspace permissions and authenticates through your Hive account."